# Look-alike pairs: telling similar Claude API features apart

Several 2025 releases have names or purposes that are easy to confuse. Four pairs are separated here.

**Claude Sonnet 3.7 and Claude Sonnet 4.** Claude Sonnet 3.7 launched on February 24, 2025 as a single model that could answer almost instantly or show extended thinking step by step. Claude Sonnet 4 launched on May 22, 2025 together with Claude Opus 4, and both had extended thinking capabilities.

**Thinking summary and `signature`.** By default, extended thinking in the Claude 4 models (Claude Opus 4 and Claude Sonnet 4) returned a summary of the full thinking process. The `signature` field of the `thinking` block carried the full thinking in encrypted form.

**Interleaved thinking and fine-grained tool streaming.** Both were betas related to tool calls, and each needed its own beta header. The first, from May 22, 2025, was about when thinking could occur: it enabled Claude to think in between tool calls and used `interleaved-thinking-2025-05-14`. The second, from June 11, 2025, was about delivery: tool use parameters streamed without buffering or JSON validation, under `fine-grained-tool-streaming-2025-05-14`.

**Web search tool and MCP connector.** Each linked a request to something outside it. The web search tool, launched on May 7, 2025, gave Claude access to up-to-date information from the web. The MCP connector, a beta from May 22, 2025, connected to remote MCP servers directly from the Messages API.